Twenty-six seconds was the median wait for first results, and that was too slow for tightly scheduled primary care visits. Clinicians also needed chart summaries that cited the underlying chart data clearly enough to verify every statement at a glance, and any model had to work within HIPAA-compliant environments and strict governance frameworks. These three challenges of speed, trust and regulatory fit held back the original version of Elation Health's Clinical Insights, launched in September 2025 with another model provider before Elation moved it to Claude.